**Q: I edited the MCP settings in my Claude Code plugin and nothing changed. Since the servers start on their own, I assumed edits get picked up on their own too. Don't they?**

They don't. The mcp-integration skill in the plugin-dev plugin (repository anthropics/claude-plugins-official) separates startup from reconfiguration. A plugin's MCP (Model Context Protocol) servers start automatically when the plugin is enabled, and the connection is established before the first tool use, so you don't launch anything by hand. Configuration changes are different: they require a restart. After editing the server definition, whether it lives in `.mcp.json` or in the `mcpServers` field of plugin.json, restart Claude Code so the new settings take effect.